# Reading the `mcp-proxy` service of a Claude Enterprise MCP tunnel, key by key

The reference Docker Compose file defines the tunnel stack's proxy as follows, with the shared hardening merge left out:

```yaml
  mcp-proxy:
    image: ${PROXY_IMAGE:?}
    command: ["-config=/etc/mcp-gateway/config.yaml", "-tunnel-domain=${TUNNEL_DOMAIN:?}"]
    volumes:
      - {type: bind, source: ./config/mcp-proxy.yaml, target: /etc/mcp-gateway/config.yaml, read_only: true, bind: {create_host_path: false}}
      - {type: bind, source: ./data/tls.crt, target: /data/tls.crt, read_only: true, bind: {create_host_path: false}}
      - {type: bind, source: ./data/tls.key, target: /data/tls.key, read_only: true, bind: {create_host_path: false}}
    restart: unless-stopped
    stop_grace_period: 35s
```

**`image`.** The `setup` service runs from `PROXY_IMAGE` as well, but it replaces the entrypoint with `/setup` and sits under `profiles: ["setup"]`. `tunnel-client` alone uses `TUNNEL_CLIENT_IMAGE`.

**`volumes`.** The list holds the config, the certificate and its key. Mounting single files instead of `./data` keeps the certificate authority (CA) key and the connect token out of the proxy's reach. `tunnel-client` uses the same read-only form with `create_host_path: false` for two files: `./data/connect-token` at `/etc/tunnel-client/connect-token`, and `./config/tunnel-client.yaml` at `/etc/tunnel-client/config.yaml`, which its `connect --config=` command reads.

**`restart`.** The proxy and the client are both set to `unless-stopped`.

**`stop_grace_period`.** The 35s value is longer than `shutdown_timeout` in the proxy config. The client's counterpart is 70s, longer than its `drain_timeout`. The order of stopping comes from the client's definition: its `depends_on` entry, `mcp-proxy: {condition: service_started, restart: true}`, makes Compose stop the client before the proxy and restart it together with the proxy.